Priyanka, a contracts counsel, added a connector to her configuration and expected a tick beside it. Instead her integrations table shows a white circle, and she wonders what it means.

The mark follows a rule in the cold-start interview of the legal-builder-hub plugin, from Anthropic's claude-for-legal repository. When probing integrations, Claude is told to report ✓ only if an MCP tool call actually succeeded. A connector that is configured but untested gets ⚪, along with a one-line how-to for confirming it. The skill says never to report ✓ based on `.mcp.json` declarations alone, and gives its reason: "that misleads users into thinking something is wired up when it isn't."

Her ⚪ means configured but not yet tested. She can follow the one-line how-to, and running the interview with `--check-integrations` repeats the availability check.